Working from a shared office network, a freelance Python developer starts the live-service tests of the Claude Agent SDK for Python and watches them hang until they run out of time. Her key is exported, so she is unsure where to look next.

The troubleshooting notes in the SDK's e2e-tests README cover this under "Tests timing out" and advise two checks. The first concerns the credential: confirm that the Anthropic API key is valid and that it has quota available. The second concerns the connection: ensure that there is network connectivity to api.anthropic.com. Both matter because the end-to-end tests in `e2e-tests/` make actual API calls to Claude. She checks her key and quota first, and then confirms that the office network can reach api.anthropic.com.